A period without Stable updates, any security fixes included, follows one particular settings change in Claude Desktop. The gap lasts until a newer Stable release comes out, and throughout it the app stays on the build it already has from the more frequently updated, opt-in channel. Anthropic described this on November 17, 2026 as what happens when a user returns to Stable from the Latest release channel.